**My Agent SDK app hands work off to subagents. I assumed my hooks only cover the main agent, so do subagent tool calls slip past them?**

That assumption is wrong: both kinds of hooks in the Claude Agent SDK fire inside subagents. Filesystem hooks, defined in `settings.json` and loaded through `settingSources`, fire in the main agent and in any subagents it spawns. Programmatic hooks, the callback functions you pass to `query()` through the `hooks` parameter, fire inside subagents too.

If a programmatic callback needs to know who triggered it, look at the hook input, which is the callback's first argument. Its `agent_id` and `agent_type` fields identify the agent that fired the hook.